# How to handle procedure codes in the Prior Authorization Review skill

The Prior Authorization Review skill, in the anthropics/healthcare repository, helps health insurance payers review prior authorization requests. Step 2b of its Intake & Assessment subskill checks the CPT/HCPCS codes, which identify the procedure or service being requested.

**1. Look up every code.** The subskill directs Claude to call WebFetch against the CMS Physician Fee Schedule once per code, at this URL pattern:

```
https://www.cms.gov/medicare/physician-fee-schedule/search?Y=0&T=4&P=0&L={code}
```

**2. Store three results.** For each code, keep whether it is valid and currently active, a short description, and its status (active, inactive or deprecated):

```python
code_details[code] = {
    "valid": result.is_valid,
    "description": result.description,
    "status": result.status
}
```

**3. Deal with a bad code.** A code is invalid if it is not found in the CMS Fee Schedule, is deprecated, or has an invalid format. Under the skill's decision policy file, rubric.md, such a request becomes PENDING, with a request for code clarification. The user picks one of three paths: supply a corrected code and retry, continue knowing the recommendation will be PENDING, or abort the review. If the user continues, or validation fails, the invalid status must be stored.

**4. Let the rubric decide.** At recommendation time, Claude is told to read rubric.md first, follow its evaluation order, apply APPROVE, PEND or DENY as the rubric defines them, and supply a rationale.

**5. Record the check.** The audit justification document lists procedure code results under Validation Checks, citing the CMS Physician Fee Schedule as their source. The same section holds provider verification from the NPI MCP Connector and ICD-10 diagnosis code validation, including billable status, from the ICD-10 MCP Connector.